Which version of a repository's instruction files does an agent read while it works on a pull request? With PR Steward, the answer is the version on the default branch. A team that wants its instructions read keeps those files on that branch. This describes PR Steward, the agent for open GitHub pull requests, when its session runs in an Anthropic-hosted environment.